CloudTrail data events are the AWS logs that audit Files API requests on Claude Platform on AWS, and they must be turned on. The counterpart for Claude Models on Google Cloud (Anthropic managed) is Data Access logs in Cloud Audit Logs, which also need enabling. Those Google Cloud logs can miss actions taken in the Claude Console; to cover them, turn on the Compliance API and read its Activity Feed.